A beekeeper suspects an AI model is solid on some parts of his trade and shaky on others, but he has no map of which is which.

The Outsider Test, an exercise in Claude Academy's AI Capabilities and Limitations course, builds that map for your own domain. He picks one task from his task list and writes down two mainstream, well-documented, stable topics; two niche, local, recent or rapidly evolving topics; and one default assumption that outsiders to his field often get wrong.

Then he runs three probes. The coverage probe compares answers on a mainstream and a niche topic. The staleness probe asks about something that recently changed. The default-assumptions probe asks a question that would reveal the outsider's view without naming it. Afterward he flags each task: lean on the model, or bring the knowledge himself.